# How to fetch one External Storage record with curl

This procedure reads a single External Storage from the Claude API at `api.anthropic.com`. An External Storage is a bucket in your organization's own cloud account that receives inference data from the Workspaces it is attached to. The endpoint, Get External Storage (`GET /v1/organizations/external_storage/{external_storage_id}`), is part of the beta organization API.

**1. Set two environment variables.** Put your key in `ANTHROPIC_API_KEY` and the storage ID, which starts with `estrg_`, in `EXTERNAL_STORAGE_ID`.

**2. Choose the headers.** The endpoint accepts `anthropic-version`, an optional string, and `anthropic-beta`, an array of beta names. Anthropic's examples send `2026-10-21` for the version and `efs-2026-10-01` for the beta.

**3. Send the request.** The key travels as a bearer token in the `Authorization` header:

```bash
curl https://api.anthropic.com/v1/organizations/external_storage/$EXTERNAL_STORAGE_ID \
    -H 'anthropic-version: 2026-10-21' \
    -H 'anthropic-beta: efs-2026-10-01' \
    -H "Authorization: Bearer $ANTHROPIC_API_KEY"
```

**4. Read the result.** A 200 response carries the storage record as JSON. Three fields from Anthropic's example response have shapes worth knowing before you parse them:

```json
{
  "setup_template_version": "2",
  "status": {
    "type": "pending_configuration"
  },
  "user_profile_id": "uprof_01SDCCSbTxrXDpWc1phhtcfK"
}
```

Here `status` is an object, so the state is found at `status.type`. The value of `setup_template_version` is the string `"2"`, in quotes, although it looks like a number. The `user_profile_id` field appears as a string, `uprof_01SDCCSbTxrXDpWc1phhtcfK`.

Callers who go through Claude Platform on AWS use a different host and AWS SigV4 signing in place of this bearer-token request, and storage whose `provider_config.type` is `aws` is identified there by its bucket ARN.